**Worked example: tracing a mixed Claude API workload**

A team has one OpenTelemetry destination configured for Claude API tracing, which exports spans (records of individual operations). Their product has three parts, and they want to know where each part shows up.

**Part 1: a research assistant on the Messages API that uses an MCP server.** A user reports a problem with a tool. Every request and notification the API sends to the server, such as `initialize`, `tools/list`, or `tools/call`, has its own MCP client span. The server receives a `traceparent` that references this span, so logging that value lets the team match a server log line to the right span. Managed Agents sessions get the same spans.

**Part 2: a feature that uses the advisor tool.** The team asks how many tokens the advisor consumes. They read the `anthropic.model_request` span created for each of the advisor's calls to its model, which lists the advisor's model and token usage.

**Part 3: an older integration on the OpenAI-compatible endpoint.** Its requests to `POST /v1/chat/completions` appear as `anthropic.chat.completions.create` spans. The team's destination is set to Full content, so the prompts and responses of these requests reach it too.

Later the team adds a workload on Claude Models on Google Cloud (Anthropic managed), where API tracing has been available since December 15, 2026. Someone holding `roles/claude.admin` adds an OpenTelemetry destination through the Claude Console or the Admin API, and spans for those requests are exported to it.